**Why a migrated project has no project memory in Claude Enterprise**

A project can arrive in Claude Enterprise without the memory that Claude had kept for it while Claude Desktop ran on a cloud provider, the setup known as Claude (third-party). Looking under **Notes from Cowork** in **Settings > Privacy > Import** won't recover it, since that item leaves project memory out. An exact, word-for-word copy of memory and project memory onto the same computer happens only in organizations for which Anthropic has turned on memory migration.